**Which Credential kind matches which Bedrock login method?**

*The Bedrock credentials card in Claude Desktop on 3P has a "Credential kind" setting, and the option names don't match the terms our AWS team uses. Which one is which?*

Each Amazon Bedrock authentication approach has its own **Credential kind** label in the in-app configuration window:

| If you authenticate with | Select |
| - | - |
| A bearer token (Amazon Bedrock API key) | **Static API key** |
| In-app AWS sign-in through IAM Identity Center | **Interactive sign-in** |
| A named AWS profile | **Cloud vendor profile** |
| Identity provider sign-in through a proxy | **Identity provider sign-in (OIDC)** |
| A credential helper executable | **Helper script** |

The two sign-in options are easy to confuse. **Interactive sign-in** uses AWS IAM Identity Center inside the app, while the OIDC option is for an authenticating proxy in front of Bedrock.